Reading a field from a null result is a risk when a Claude API structured-output response arrives with empty `content`. In that case the Python and TypeScript SDKs set `parsed_output` to null. Truncated JSON is handled differently and produces a raised error. A caller therefore needs both a null check and error handling around the method that validates responses against a schema, `client.messages.parse()`.